A developer building on the Model Context Protocol (MCP) may want one request to wait longer for its response than another before it is cancelled. Version 2026-07-28 of the specification provides for this at the tooling level: MCP SDKs, along with other middleware, SHOULD make request timeouts configurable on a per-request basis. The requirement level is SHOULD, a recommendation rather than a MUST.